**Glossary: five terms that come up when building on Claude Opus 5.6**

**Model ID.** The string that selects a model in a request. For Claude Opus 5.6 it is `claude-opus-5-6` on the Claude API and `global.anthropic.claude-opus-5-6` on Amazon Bedrock (bedrock-runtime). IDs belong to a naming scheme that also includes aliases and pinned snapshots, and https://platform.claude.com/docs/en/about-claude/models/model-ids-and-versions describes how all three work.

**Thinking block.** A piece of a response that holds the model's thinking. Adaptive thinking is always on in Claude Opus 5.6, and effort controls its depth. An application that sends thinking blocks back to Claude Opus 5.6 can receive a 400 error if it has changed earlier turns of the conversation.

**Preserved thinking.** The topic that accounts for that error. Its page, https://platform.claude.com/docs/en/build-with-claude/preserved-thinking, explains why edited history combined with returned thinking blocks can cause a request to be rejected.

**Published system prompt.** A system prompt is a set of instructions given to a model ahead of a conversation. The one that Claude Opus 5.6 uses on claude.ai and in the Claude apps can be read in the system prompts part of the Claude Platform release notes, at https://platform.claude.com/docs/en/release-notes/system-prompts/claude-opus-5-6.

**System card.** The document on anthropic.com that reports the safety evaluations of Claude Opus 5.6 and the decisions made about deploying it: https://www.anthropic.com/document/claude-opus-5-6-sonnet-5-6-system-card. It should not be confused with the announcement, which is the launch post on the same site, or with the system prompt, which shares only a word with it.